**Q: Scopes for Zoom Mail delegates?**

The granular OAuth scopes reference in the partner-built Zoom plugin (Anthropic's knowledge-work-plugins repository) gives each of the four mailbox delegate endpoints its own scope:

| Endpoint | Scope |
|---|---|
| Grant a new delegate access on the mailbox | `email:write:setting_delegate` |
| Revoke an existing delegate access from the mailbox | `email:delete:setting_delegate` |
| Get the specified delegate on the mailbox | `email:read:setting_delegate` |
| List delegates on the mailbox | `email:read:list_setting_delegates` |

All four also come in an `:admin` form, for example `email:delete:setting_delegate:admin`. Note the naming shift for listing: it adds a `list_` prefix and uses the plural `setting_delegates`, while grant, revoke and get use the singular `setting_delegate`.